**I remember that editing a skill took it out of action until the security scan was done. Is that still how Claude Desktop behaves?**

That was the behavior before Claude Desktop 20.12914.0. With skill scanning on in Claude Desktop on third-party (3P), those older releases took the earlier version of a skill out of use as soon as the user saved the new one, and only plugins kept their previous version working during the scan.

From Claude Desktop 20.12914.0, skills and plugins are treated alike: the version that the user had before remains in use until the new version passes the scan. Skill scanning is the optional check for malicious skills and uploaded plugins that an administrator turns on.